A response parser that looks for `code_execution_result` will stop finding it once requests move to a current version of Claude's code execution tool. That type belongs to the Python-only legacy version, `code_execution_20250522`. With `code_execution_20250825` or later, the Claude API reports Bash commands as `bash_code_execution_result` and file operations as `text_editor_code_execution_*_result`, so any programmatic parsing logic needs a review against those names.